`CreateErrorBitmapSource` is the example method that the Zoom plugin's Video SDK Windows guide, in Anthropic's knowledge-work-plugins repository, uses to demonstrate a WPF `WriteableBitmap` with `PixelFormats.Bgr24`. Each pixel takes 3 bytes in blue, green, red order, at `backBuffer + y * stride + x * 3`, where `backBuffer` comes from `BackBuffer` and `stride` from `BackBufferStride`. Writing 0, 0, 255 to every pixel fills the image with red.

```csharp
byte* pixel = backBuffer + y * stride + x * 3;
pixel[0] = 0;    // Blue
pixel[1] = 0;    // Green
pixel[2] = 255;  // Red
```